Five minutes is the window to keep in mind when pacing turns in a Claude Managed Agents (beta) session. If a user's follow-up arrives two minutes after the previous turn, it falls inside that window and can benefit from cache reads, which bring the per-token cost down. The window comes from the default TTL (time to live) that applies to the session's prompt cache entries.